Which Git hosts may a session reach? In self-hosted Claude Managed Agents, only the ones that you have allowed, and this holds for GitHub as much as for any other provider. You allow a host by writing it in the server's settings file and then applying the change. For GitHub, the value `github.com` goes under `git.allowed_hostnames`:

```yaml
git:
  allowed_hostnames:
    - github.com
```